**Updating shell scripts for `ant` 2.0.0: what replaces the credential flags?**

Version 2.0.0 of the `ant` CLI, the release for Claude API version `2026-10-21`, dropped `--api-key` and `--auth-token`. Values typed on a command line show up in shell history and process listings, and both flags had printed a deprecation warning since v1.27.0. A script that still uses either one stops with `flag provided but not defined`.

- For `--api-key <key>`, use `ANTHROPIC_API_KEY`, `--api-key-stdin`, or `ant auth login`.
- For `--auth-token <token>`, use `ANTHROPIC_AUTH_TOKEN` or `--auth-token-stdin`.

```bash
# Before
ant --api-key "$KEY" models list

# After
export ANTHROPIC_API_KEY="$KEY"
ant models list
```